**I've got a confusing stack trace and don't want to install anything. Is there a quick way to get Claude's take on it?**

Yes. Anthropic's article "Fix software bugs faster with Claude," published October 28, 2025, points to Claude.ai for this kind of job. It recommends Claude.ai for three things: quick error analysis, generating hypotheses about what went wrong, and making sense of stack traces. The article describes Claude.ai as a free web interface that needs no setup and can be reached from any browser, from a desktop, or from a mobile device.